The error log of a veterinary appointment-reminder tool fills with the same line: HTTP 401, `authentication_error`. The code hasn't changed, and the developer searches the Claude Console for a switch to reactivate the credential.

On the Claude API, one cause of a 401 `authentication_error` is an expired Developer API key, the secret created in the Console and sent with each request. The API keys table in the Console shows each key's expiration, so the developer can check whether the date has passed.

If it has, no switch exists. An expired key can't be turned back on, and deleting it is the only action available for it. To restore access, the developer creates a new key on the API keys page (`platform.claude.com/keys/api-keys`) and gives it to the reminder tool in place of the old one.